After investigating the flagged messages in a Safety Case from Anthropic, a team has to give one overall finding: either `violation` or `no_violation`. That finding covers the entire case, while separate judgments on individual messages go in the optional `verdicts` list. In the Safety Cases API (beta), the overall finding is sent in `determination`, which is required.